Step 0 of `modernize-transform`, a command in Anthropic's Code Modernization plugin, requires a working toolchain for the target stack. The runtime, package manager and test framework must respond to checks such as these pairs:

```
java -version   mvn -v
node -v         npm -v
python3 -V      pytest --version
```

If they do not, Claude is told to stop, say what to install, and point to `/code-modernization:modernize-preflight $system $target_stack`. The command's stated reason is that holding a plan gate at that moment would only defer the failure an hour.